Kofi runs the enquiry desk for a regional bus operator and is prototyping a timetable helper. For a week he has been quizzing Claude Sonnet 5.5 on claude.ai, asking it to recite its own background instructions and pasting the fragments into a spreadsheet, hoping to piece the full text together.

He can stop guessing. Anthropic publishes the system prompt, meaning the standing instructions given to the model, that Claude Sonnet 5.5 uses on claude.ai and in the Claude apps. It sits in the Claude Platform release notes at https://platform.claude.com/docs/en/release-notes/system-prompts/claude-sonnet-5-5.

The address ends in the model ID, `claude-sonnet-5-5`, so Kofi can confirm he is reading the text for the version he tested. The published prompt is described as the one for claude.ai and the Claude apps. Claude Sonnet 5.5 is a legacy model that is still available; Claude Sonnet 5.6 is the current Sonnet model.